`per-turn-control-2026-07-01` is a value that Claude Desktop on 3P sessions send in the `anthropic-beta` header. It appears in Claude Desktop 19.28495.1 or later, for sessions on newer models such as Claude Sonnet 5.5, unless `toolSearchEnabled` is `false`. The value is sent on most LLM gateway deployments, and also on the deployments where MCP tool search is off by default, such as Microsoft Foundry.